A genealogy research assistant promises subscribers six expert reviews per family-tree conversation. The developer's draft code rebuilds the whole message history after the sixth review, deleting every trace of the stronger model.

That cleanup is unnecessary. The app uses Claude's advisor tool (beta on the Messages API, header `advisor-tool-2026-03-01`), in which an executor model, here Claude Sonnet 5.6, consults an advisor such as Claude Opus 5.6 mid-generation. A conversation-level budget is counted in your own code. Once it is spent, leave the `advisor_20260301` tool out of `tools`, and keep old `advisor_tool_result` blocks where they are.

```python
# Python
if advisor_calls >= 6:
    tools = [t for t in tools if t.get("name") != "advisor"]
```

Requests that send earlier thinking blocks back can get a 400 error after the removal unless `prefix_mismatch_behavior` is set to `"drop_block"`.